Suppose a service keeps conversations for several customers in a single store and sends them back to Claude Haiku 5.5 through whichever account is at hand. When a stored conversation leaves through a different, unlinked account, the Claude API discards its thinking blocks, which carry the model's earlier reasoning, and the call completes without that reasoning. To preserve it, the service routes every conversation to the account where it was generated. This is the same-account replay rule for Claude Haiku 5.5 thinking blocks, and it belongs on the checklist when migrating from earlier Haiku models.